**Two meanings of one `content_scan` result**

`content_scan` holds the result of scanning a plugin version in the Claude Enterprise Plugins API. When its `assessment` reads `warn`, the value has two possible origins. The scan may have raised a warning, or it may have failed and then been allowed by someone in claude.ai. The response has no marker that separates these cases. Allowing also leaves some results untouched: if a version's scan already reads `warn` when someone allows it, its `content_scan` stays as it was.